**`summary.json` in eval hill-climbing**

`summary.json` is the per-variant report header in the `/claude-api hillclimb` workflow, where a variant is the baseline or one round's changed version of a Claude-powered app. It does not hold aggregate stats, because the report recomputes those from the per-case file `results.jsonl`. All fields are optional, and `target` is one of `"system_prompt"`, `"skill"`, `"tools"` or `"code"`.

```json
{ "description": "Enable web_search tool",
  "target": "system_prompt",
  "suspicious": "val lift not replicated on a second seed" }
```